Before Microsoft Purview labels can be blocked, Claude needs to verify an Entra role and read the tenant's list of labels. A Microsoft sign-in serves those two purposes, and Claude reads no files or email with it. The sign-in expires quickly, so the name and tenant ID should be reviewed and confirmed without delay. The account must hold a qualifying role, Compliance Administrator for example. The steps start in a web browser at Organization settings > Data and privacy > "Blocked sensitivity labels," where "Connect tenant" both begins and confirms the link. Sensitivity label blocking is in beta for Claude Enterprise plans.